Charlie Flanagan, Chief AI Officer of the investment firm Balyasny Asset Management (BAM), said that AI agents had changed the question his firm asks. In an Anthropic interview published September 17, 2026, he described the earlier approach this way: "We used to build expert systems and teach people to automate the processes they already had." The firm's present approach, in his account, is to look at the outcome it wants and ask whether a better way of reaching it exists.